**Q: So I've got database schemas and a pile of API docs that Claude should consult while using my skill. Where should all that go?**

Put it in the skill's `references/` directory. The skill-creator guide in Anthropic's plugin-dev plugin describes that folder as documentation meant to be loaded into context as needed, to inform Claude's process and thinking. Its use cases are database schemas, API documentation, domain knowledge, company policies and detailed workflow guides.

Example filenames in the guide include `references/finance.md` for financial schemas and `references/api_docs.md` for API specifications. The benefit is that `SKILL.md`, the skill's required instruction file, stays lean, because reference files are loaded only when Claude determines they are needed.